**The stream goes quiet right after the command input finishes. Is it stuck, and where do I read the return code?**

That pause is the command running. In a streamed Claude API response (`"stream": true`), each code execution result block is delivered whole in one `content_block_start` event once execution finishes:

```sse
event: content_block_start
data: {"type": "content_block_start", "index": 2, "content_block": {"type": "bash_code_execution_tool_result", "tool_use_id": "srvtoolu_xyz789", "content": {"type": "bash_code_execution_result", "stdout": "   A  B  C\n0  1  2  3\n1  4  5  6", "stderr": "", "return_code": 0, "content": []}}}
```

The block's `tool_use_id` matches the `id` of the call that produced it. Inside, the `bash_code_execution_result` holds `stdout`, `stderr`, `return_code` and `content`. A `return_code` of 0 means success, and a non-zero value means failure.